**`chatAdvancedFileAnalysisEnabled` and `coworkEgressAllowedHosts` (Claude Desktop)**

`coworkEgressAllowedHosts` began to govern Chat's file-analysis sandbox in Claude Desktop v2.42304.0 (2026-10-15), a change that also concerned the `chatAdvancedFileAnalysisEnabled` key. Commands running in that sandbox became able to reach the hosts listed in `coworkEgressAllowedHosts`. When no list was set, or the list was empty, those commands had no network access.